**Q: Am I right that Claude Code treats the local copy of my organization's server-managed settings like my own settings files, and asks before it edits it?**

Yes, from Claude Code 2.1.314. That version changed Claude's file tools to ask before editing the local copy of your organization's server-managed settings, as they do for your settings files. The release included a second change that brings one behavior in line with an existing one. The `/ultrareview` slash command now checks workspace trust before it runs git, as the `claude ultrareview` command does. Both ways of starting that review therefore make the trust check ahead of running git.